A Ruby developer writing a Claude API message with SDK v2 (API version `2026-10-21`) can choose among three forms. The hash form is unchanged by the upgrade. If the role is supplied as an argument, the union's constructor picks the matching class and returns an instance of it:

```ruby
Anthropic::MessageParam.new(role: :user, content: "Hello, Claude")
```

The third form skips `role:` altogether by naming the role's own class, as in `Anthropic::UserMessageParam.new(content: "Hello, Claude")`.